**Five phases from use case to scaffolded MCP project**

Five phases lead from an idea for a Model Context Protocol (MCP) server to a scaffolded project. Questions about the use case come first. A deployment model is then recommended, a tool-design pattern is selected, and a framework is picked, with scaffolding as the last step. This structured sequence is the workflow of `build-mcp-server`, which serves as both the core skill and the entry point of the MCP Server Dev plugin in the Claude plugin marketplace.